The Code of Conduct in the contributing guide of the partner-built Zoom plugin for Claude (repository anthropics/knowledge-work-plugins) has four points. It asks contributors to the Zoom Developer Platform Agent Skills to be respectful and constructive, to focus on improving the documentation, to credit sources appropriately, and to follow Zoom's developer terms of service.